Before designing an enterprise agent or starting production-grade building, a team should have its information security, privacy and audit requirements in writing, covering both the agent and every component around it. The usual owners are the security, compliance and audit teams, and collecting the list can take longer because the requirements sit with several of them. Anthropic gives this recommendation in "Don't let infrastructure slow down your agent build," under the week-one request named security and compliance requirements.